Streaming, batch processing, the Files API and prompt caching are all supported on Claude Platform on AWS.

- Streaming uses SSE, with full support, for real-time responses.
- Batch processing accepts batch requests for high-throughput workloads.
- The Files API uploads files that later requests can reference.
- Prompt caching stores tools, system prompts and message history to reduce latency and cost, with the 5-minute TTL, the 1-hour TTL and automatic caching available.